**Recognizing an ID that starts with `msgbatch_`**

An identifier beginning with `msgbatch_` names a batch of Claude requests submitted for asynchronous processing. The Claude Cookbook's October 8, 2024 tutorial printed two such IDs, `msgbatch_01GgqTz9XzriGNHzTSGZsJJ8` and `msgbatch_011FAkvqkL8pEskdyS3xdmNW`. Both objects, retrieved through `client.beta.messages.batches` in the Anthropic Python SDK, reported the object type `'message_batch'`. These values appear in the `id` and `type` fields of a batch in the Message Batches API.